**Fast mode and Claude for Government**

Fast mode is a Claude Code feature that isn't available in the command-line tool when the tool is connected to Claude for Government through the agency's gateway sign-in. It joins the features that require a claude.ai account, such as cloud sessions, Remote Control, and cloud scheduled tasks, on the list of things this setup does not offer. Claude Code itself is in early access in Claude for Government, and agencies request access through their Anthropic representative.